Whether a team works through Amazon Bedrock (`bedrock-runtime`), Claude Platform on AWS, Claude in Microsoft Foundry, or the Claude API directly, it gained a new model for well-scoped coding, agent, and enterprise workloads on December 21, 2026. So did users of Claude Models on Google Cloud, in both its Anthropic managed and Google managed forms, which brings the count to six platforms. The release was Claude Sonnet 5.6 (`claude-sonnet-5-6`).